**Worked example: fitting a renewal clause into a procurement summary**

Suppose a completed contract review has to be summarized for procurement with the stakeholder-summary skill, from the commercial-legal plugin in Anthropic's claude-for-legal GitHub repository. The contract contains this clause, which is the skill's own example:

> "Except as expressly provided in the Order Form, renewal of promotional or one-time priced subscriptions resets to list price"

**Does this reader need it?** By the skill's audience table, procurement cares about price, renewal mechanics and approval routing, and not about liability cap structure. A clause on renewal pricing touches two of those interests. Had the reader been a department head who owns the budget, the interests would be whether the team can use the product, what happens if it breaks, and cost, with indemnity scope omitted.

**Where does it go?** The summary must total under 200 words across four parts: a paragraph with the verdict and a plain-English description of the agreement, a paragraph on the catch, a checklist of two or three actions, and a one-line close with approval timing. The catch is whatever would surprise the stakeholder later if nobody mentioned it now, so a price reset would suit that paragraph.

**How is it worded?** There are three candidates.

- The full conditional sentence, quoted as above, is what the skill requires of any quotation.
- The cut-down quote "renewal resets to list price" is ruled out, because it drops the condition and misrepresents what the term does.
- A paraphrase is the fallback when the full quote does not fit the length cap. "For promotional pricing, renewal resets to list" counts as fair. The shorter "renewal resets to list" does not, since it promotes the exception to the rule.